Several log lines with different numbers came back after a coworker asked Claude to check a kiln schedule, and the developer at the tile factory can't tell which line matters.

For a Claude Enterprise MCP tunnel on Kubernetes, this command runs within 2 minutes of the test call:

```bash
kubectl -n mcp-tunnel logs -l app.kubernetes.io/component=gateway \
  -c mcp-proxy --prefix --tail=-1 --since=2m | grep "request completed"
```

Pick the line whose `request_host` holds the connector's hostname. Its `status` is the response from your own MCP server.

| What you see | Meaning |
| --- | --- |
| `200` or `202` at the time of the request | The tunnel works |
| `401` before sign-in | Normal |
| No line, or another status for the call | Find where the request failed |

Timing is part of the reading: a `200` counts when it matches the moment of the request, and a `401` is expected only before the member signs in.